**How do I get my repo into the sandbox when a session starts?** The host is already allowed on our self-hosted Claude Managed Agents server, and I can't tell what the create request needs.

Add a `github_repository` resource when you create the session, and give it the repository's HTTPS URL and an access token. Despite the name, that resource type is the one to use for any Git host, GitHub or otherwise.

Before you attach anything, look at who has commit rights. A repository can hold skills in its `.claude/skills` directory, and anyone able to commit can use those skills to instruct the agent. Confirm that you're comfortable with that list of committers first.